**Q: We're worried our shopping agent will read a review saying "great for wide feet" and decide the customer has wide feet. How do you stop that?**

Anthropic's commerce agents guide (September 2, 2026) handles this in the design of the memory extractor, the separate agent that turns conversations into stored facts. The extractor reads only the user's and the assistant's text and never sees tool results, so a product description or a review can't become a fact about the user. Because it is separate, it can also be prompted precisely. Its prompt lists what counts as a fact: a stated size, a dietary constraint, a fulfillment preference, a merchant's usual materialized views. It also lists what doesn't, such as anything from a listing or a one-off detail.